For a draft PDF that is needed only during a two-hour working session, a C# app can make the Claude Files API upload temporary. It passes the lifetime, in whole seconds between 3,600 and 7,776,000, to `client.Files.Upload` (Anthropic C# SDK 12.41.0 or later, no beta header). The lifetime is final once set and is no promise of deletion. `ExpiresInSeconds` carries it in, and `ExpiresAt` on the result shows when the file expires.

```csharp
FileMetadata draft = await client.Files.Upload(new FileUploadParams
{
    File = new BinaryContent
    {
        Stream = File.OpenRead("draft.pdf"),
        FileName = "draft.pdf",
        ContentType = new("application/pdf"),
    },
    ExpiresInSeconds = 7200,
});
Console.WriteLine(draft.ExpiresAt);
```